While writing onboarding notes for new teammates, Daniel, a tech lead at a software agency, drafts a template settings file for the team's Zoom project. He sees two token names in the code and can't decide whether they belong in the template beside the app credentials.

The Zoom plugin in Anthropic's knowledge-work-plugins repository treats them separately. Its REST API environment variables reference lists two names under the heading "Runtime-only values":

```
ZOOM_ACCESS_TOKEN
ZOOM_REFRESH_TOKEN
```

Neither is among the standard `.env` keys, which are `ZOOM_CLIENT_ID`, `ZOOM_CLIENT_SECRET`, `ZOOM_ACCOUNT_ID`, `ZOOM_REDIRECT_URI` and `ZOOM_WEBHOOK_SECRET`. The reference gives a Zoom Marketplace location for each of those five and none for the two tokens. Daniel builds his template from the standard keys that the project needs and describes the access token and refresh token in his notes as runtime-only values.